An engineer supporting a finance team is writing a parser for the results of code runs. He wants to pick out the entries that point to a file and record each file's identifier in a log.

The Claude Messages API describes such an entry with two objects, `CodeExecutionOutputBlock` and `CodeExecutionOutputBlockParam`. Both have the same two fields: `type`, which is `"code_execution_output"`, and `file_id`, which is a string. His parser can match on the type value and then read `file_id`:

```python
if block["type"] == "code_execution_output":
    log.append(block["file_id"])
```

He should match the whole string, because a similar pair exists for bash. `BashCodeExecutionOutputBlock` and `BashCodeExecutionOutputBlockParam` also carry a `file_id`, but their `type` is `"bash_code_execution_output"`.